Porting a login page into a new template engine, the developer of a board-game scoring app retyped the little Claude icon from memory, and it came out black and oversized. The Claude button samples in Claude Platform OAuth give the exact attributes. The logo is a single SVG `<path>` with `fill="#D97757"`, drawn in a `0 0 24 24` view box, with `width` and `height` both 20 and `aria-hidden="true"`.

```html
<svg xmlns="http://www.w3.org/2000/svg" viewBox="0 0 24 24" width="20" height="20" aria-hidden="true">
  <path fill="#D97757" d="…"/>
</svg>
```

The long `d` value is omitted here and is copied in full from Anthropic's sample. The same logo markup appears in both the sign-in button and the Linked billing button. Claude Platform OAuth is a Beta Service, which can change during the beta and might not be suitable for production use.